# Questions about permissions and approvals in the Claude Agent SDK for TypeScript

**My script calls `query()` without `canUseTool`. How do I see denied tool calls?**
That setup, like running with `-p`, is a bare headless session. Version 0.3.223 made such sessions emit `system/permission_denied` stream events whenever a tool call is auto-denied.

**Can my application be told that a permission prompt is pending?**
Yes, with a Notification hook. Version 0.3.233 made these hooks fire for pending permission prompts on the SDK path, in line with the interactive REPL.

**Can the host tell auto mode something about a tool result?**
Auto mode has a permission classifier, and version 0.3.236 gave hosts a channel to it. A `PostToolUse` hook can return `hookSpecificOutput.classifierContext`, a short host-asserted note about the call's result. The classifier reads that note together with the result.

**One session that runs without asking must receive messages from another of the same kind. What helps?**
Version 0.3.234 allowed a peer `origin` injected by the host to state the sender's permission class in `fromMode`. A message of the same class is then delivered to a recipient that runs without asking.

**How do I know that a session declined a peer's message?**
Watch `command_lifecycle` for the terminal state `refused`. Version 0.3.238 introduced it for cross-session peer messages that the receive-side policy declines. Earlier versions produced no lifecycle frames for those messages.